B12 is a plugin listed in the Claude marketplace on claude.com, at claude.com/marketplace/plugins/b12. It bundles two skills for working with B12 websites. The first, Website Generator (identifier `website-generator`), creates a B12 website from a brief description. The second, B12 Website Editor (identifier `b12-website-editor`), edits a live B12 website using Claude's browser access in Claude Cowork. The listing page carries an "Add to Claude" button and shows both skills under "What's included."